Attaching a sample to an object definition makes the Claude API reject a structured outputs schema with a 400 error:

```json
{
  "type": "object",
  "properties": { "city": { "type": "string" } },
  "required": ["city"],
  "additionalProperties": false,
  "example": { "city": "Lisbon" }
}
```

Moving the sample onto the `city` string avoids the error, though the API enforces nothing from it. The three rejected positions are on an object, beside `anyOf`, and beside `$ref`. The keyword here is `example`, and Pydantic's `ge`, `gt`, `le`, `lt`, `multiple_of`, `max_digits`, and `decimal_places` are treated identically. On Claude 5.5 and earlier models, certain rules and limits aren't the same.